An invoicing product uses Claude to sort uploaded receipts into fixed expense categories. Users write no instructions and see only a category, and the product enforces both limits. The vendor offers Enterprise Frontier Safeguards (EFS) on Claude Platform and has begun building an eligibility gate for every signup.

A gate on every account isn't needed here. The sorter is a non-promptable offering, one where the product reliably limits instructions, output, or both, and so determines what Claude can be used for. With EFS on Claude Platform, a non-promptable offering can serve all of its end customers, meaning the vendor's own customers.

Eligibility is required only of end customers who store their own safety data and review their own Safety Cases. The vendor can narrow the check to that group. For EFS on a cloud platform, including Claude Platform on AWS, start instead with the requirements for each kind of offering.